# Design note: from token claims to identity and role

When a caller presents an OpenID Connect token to a self-hosted Claude Managed Agents server, the issuer's entry in `auth.issuers` decides who the caller is and which role the caller gets. This note sets out the choices involved.

**Labeling the issuer.** `name` is required. It appears in log lines and is recorded as part of the creator of every resource, so pick a label that will be meaningful in both places.

**Identifying the person.** `subject_claim` selects the identifying claim, and it is `sub` unless you change it. If the identifier is nested, give a JSON Pointer, which is any name beginning with `/`, such as `/profile/id`.

**Carrying identity into agent tokens.** Agent tokens are the tokens that the server's agent identity feature signs. For a subject claim other than `sub` or `oid`, `stable_subject` comes into play. At its default, `false`, agent tokens leave out the `actor_sub` and `actor_iss` claims. Setting it to `true` is the operator's confirmation of two things: the provider never changes a person's value of the claim, and it never hands that value to someone else. The server takes this on trust. With `sub` or `oid` as the subject, the field doesn't apply.

**Finding groups.** `groups_claim` names the claim that lists the caller's groups. It defaults to `groups` and accepts a JSON Pointer in the same way.

**Assigning a role.** `roles` pairs each `group` with a `role` of `admin`, `developer` or `user`. Groups can be literal or patterns. The pattern `team-?` matches `team-a` but not `team-ops`, because `?` stands for one character, whereas `team-*` matches both, because `*` stands for any run of characters. When several pairs match, the highest role is the one granted.